**`docker compose up -d` in the sample key replacement**

`docker compose up -d` restarts the self-hosted Claude Managed Agents server with its new API key. Run it in the running release's Compose directory, which after an upgrade is the new directory. Earlier in the procedure, stop clients and your own workers and wait 1 minute longer than `CMA_SANDBOX_MAX_IDLE` from the running release's `.env`, or 2 minutes by default. Set `CMA_SERVER__API_KEY` in both the old and the new `.env`, and save the logs, which the restart erases.